Read access to one file is enough for a process to call the Claude API as your workload when the Anthropic SDK gets its Idira Secure Workload Access (SWA) JWT-SVID (SPIFFE identity token) from disk or a shared volume. In that design spiffe-helper keeps the file current, and nothing but the workload may be able to read it. If you would rather fetch the JWT-SVID in application code, use a token provider, which depends on a third-party SPIFFE library and is not offered for every language.